Marisol owns a twelve-person architecture studio on a Claude Team plan. Her staff keep asking a quick question, realizing halfway through that the job involves spreadsheets and drawing lists, and starting over in a different part of the app.

The unified Claude experience removes that up-front choice by bringing chat and Cowork together on web, desktop, and mobile. Every chat starts the same way. When a task needs to run code or work with files, Claude continues that chat in an Anthropic-managed cloud environment, called a Cowork cloud session, and returns the finished work for review.

To enable it for everyone, Marisol signs in as an Owner or Primary Owner, opens Organization settings > Capabilities, and turns on Chat and Cowork unified. Cloud code execution and file creation must also be on. Anyone who doesn't see the change right away should refresh the Claude app.